**Q: Nobody paused our coordinator, yet starting a session on it returns `agent_paused`. What's going on? This is self-hosted Claude Managed Agents.**

Check the coordinator's subagents. If one of the agents it lists as a subagent has been paused, new sessions of the coordinator are turned away too. The error is the same one that the paused agent's own clients see: a `400` with `error.details.error_code` set to `agent_paused`.

To find the cause, retrieve each listed subagent and look for a `status.type` of `pausing` or `paused`. The pause may also have affected coordinator sessions that already existed. Where the subagent was running a command in a coordinator's session, that session's sandbox ends, and unpausing doesn't restore its processes, logs, or files outside a `/workspace` volume.